# How to share an MCP server with your team in Claude Code

MCP (Model Context Protocol) servers connect Claude Code to outside tools and data. Project scope is the installation scope for a server that a whole team should use in one repository.

**1. Add the server with `--scope project`.**

```bash
claude mcp add --transport http shared-server --scope project https://example.com/mcp
```

Claude Code creates `.mcp.json` at the project's root directory, or updates it if the file exists:

```json
{
  "mcpServers": {
    "shared-server": {
      "type": "http",
      "url": "https://example.com/mcp"
    }
  }
}
```

**2. Commit the file.** Version control is how the configuration reaches other people. With `.mcp.json` checked in, every teammate gets the same MCP tools and services. The server loads in this project only.

**3. Tell teammates to expect a prompt.** In an interactive session, Claude Code asks for approval before it uses a server from `.mcp.json`, as a security measure. Anyone who wants to redo their answers can clear them:

```bash
claude mcp reset-project-choices
```

**4. Know where the prompt doesn't appear.** Claude Code can't show it in `claude -p` runs, in Agent SDK sessions, or in cloud sessions outside a project's threads, so those sessions load project-scoped servers without asking. The prompt is also skipped in a session that you start in the `bypassPermissions` permission mode when `skipDangerousModePermissionPrompt` is set in your user settings or in managed settings.